A chat interface with a panel that shows the model's reasoning needs human-readable text to put in it. Claude Fable 5.2 supplies summaries of its thinking when the Messages API request asks for them. Whatever arrives in the `thinking` field is meant for display alone, so code moving from Claude Opus 4.8 that parses the field should be checked to confirm it only presents the text. The request setting that produces the summaries is `thinking.display`, set to `"summarized"`.